**Troubleshooting: the machine name is missing from Claude Desktop SSH telemetry**

*Symptom:* a name such as `host.name=build-7` was set in the `OTEL_RESOURCE_ATTRIBUTES` variable to label a remote machine, but OpenTelemetry data from Claude Code in Desktop SSH sessions doesn't carry it.

**The variable is on the wrong computer.** Desktop doesn't pass a value set on the computer that runs Desktop to the SSH session. Set it under `env` in the managed settings file on the remote machine.

**The variable is in a login-shell file.** A telling sign is that the name arrives when `claude` is run from a login shell but not in a Desktop SSH session. Desktop doesn't start Claude Code through a login shell, so an export in `/etc/profile`, or another file that only login shells read, has no effect there. The managed settings file on the remote machine is again the fix.

**A value contains a space.** Claude Code can then leave `host.name` off events and datapoints. Run `/status` in a terminal session on the remote machine to see which value has the space, and take it out. A value that needs a space uses percent-encoding, as in `org.name=Example%20Organization`. Other characters outside the allowed range are percent-encoded too, and `=` in a value is written `%3D`.

**Something else already sets the variable.** In a session that the desktop app starts, a variable present in the launch environment can take precedence over settings files. The debug log can name an ignored variable. One known case is a third-party Desktop deployment that names an OTLP endpoint in the environment it provides: that environment carries Desktop's own `OTEL_RESOURCE_ATTRIBUTES`.